**Are the dates on a Claude API organization invite numeric epoch values? I need to know how to parse them.**

They are timestamp strings in the example response of the Get Invite endpoint (`GET /v1/organizations/invites/{invite_id}`), which retrieves an invite by ID. Three fields carry them: `accepted_at`, `expires_at` and `invited_at`. This excerpt shows the example values:

```json
{
  "accepted_at": "2019-12-27T18:11:19.117Z",
  "expires_at": "2024-11-20T23:58:27.427722Z",
  "invited_at": "2024-10-30T23:58:27.427722Z"
}
```

Each value is a quoted date and time ending in `Z`. The number of fractional-second digits varies across the example: `accepted_at` has three, while `expires_at` and `invited_at` have six.